A sector regime often supplies the controlling floor for a launch and is not a footnote, so burying it inside category 6, Regulatory, is something Claude is told to avoid. Where a launch triggers a sector hint that no dedicated base-framework category covers, the review gains a new category, such as "6a. Sector overlay — children / COPPA + CA AADC". That instruction and its reasoning come from the launch-review skill of the product-legal plugin in Anthropic's claude-for-legal repository.